Claude Cowork, according to Anthropic's product guide for it, can read a connected folder of research material, such as articles, PDFs, screenshots and notes, and turn it into a structured markdown brief. The brief is saved in the folder the user specified and carries inline citations that tie each point back to a source file. The guide says Claude Cowork will usually ask a clarifying question or two before starting, about the audience, the length or which sources to prioritize.